**Operating rules for long story-writing sessions on Claude Fable 5.1**

These rules cover a collaborative fiction app on the Claude API with thinking enabled. Sessions run for hundreds of turns, so the context window, the text the model can reference while responding, needs active management.

**Rule 1: count old thinking as input.** Claude Fable 5.1 keeps thinking blocks from previous assistant turns by default, and they occupy the window like any other input tokens. The rule is the same if the app moves to Claude Fable 5, Claude Fable 5.2, Claude Mythos Preview, Claude Mythos 5, Claude Mythos 5.1 or Claude Mythos 5.2.

**Rule 2: do not borrow estimates from a stripping model.** On a model such as Claude Haiku 4.5, each turn's thinking is generated as output and then left behind. The next input contains the system prompt, the messages and the text response, and the API drops any passed-back thinking blocks itself to save capacity for conversation content. A growth estimate built on that behavior leaves out tokens that Claude Fable 5.1 retains.

**Rule 3: change the default with the feature built for it.** If old reasoning is not wanted in the window, use thinking block clearing, which overrides a model's default.

**Rule 4: compact on the server.** Server-side compaction is the primary context management strategy for long-running conversations and agentic workflows that approach the limit.

**Rule 5: curate before the window is full.** Accuracy and recall degrade as the token count grows, an effect named context rot. Abandoned drafts left in context add tokens, so decide what belongs there even when space remains.